Zoom scope names, says the Users API reference in the partner-built Zoom plugin of Anthropic's knowledge-work-plugins repository, "are defined per operation and frequently use granular scope names." The file's endpoint tables show method, endpoint, summary and operation ID, with no column for scopes. It tells the developer to check the Zoom API Hub page for the operation in question to get the exact scopes, and to do this before implementation.